**Q: Claude Desktop had a few graphics crashes on my Windows PC, and now hardware acceleration is off. I didn't change anything. How do I get it back?**

The app most likely switched it off itself. Claude Desktop v20.24353.0, released on 2027-01-05, changed the app on most Windows PCs to turn hardware acceleration off after three graphics crashes in quick succession.

To turn it back on, open Help > Troubleshooting and uncheck Disable Hardware Acceleration. The menu item is worded as a negative, so a check mark means acceleration is off and clearing the check mark restores it. The automatic shutoff was described for most Windows PCs, which means some Windows machines don't get it.